Asked what she wants from her agent, the editor of a logistics newsletter says "a useful summary." That is too vague to grade. Q2 of the interview in launch-your-agent, a Claude Code skill from Anthropic, asks what "done" looks like, and it comes only after the job is understood, under a step named "Outcome & evals".

Q2 pushes toward something checkable, such as "a markdown file with the 5 most important items, each with a link and one line of why". The answer maps to the Claude Managed Agents Outcome: its `description` (the task), a markdown rubric of per-criterion checks, and `max_iterations`.

The skill calls for 3–6 explicit criteria, each independently gradeable, because vague criteria lead to noisy grading. If the editor has a known-good past issue, the rubric is derived from what makes that example good.